**A subtask inside a run turns out to be huge**

An agent working in a thread of a workflow run may find that its piece of the job is itself large, yet in Claude Managed Agents (beta) it can't launch a run of its own. Runs, which are executions of agent-written workflow programs, don't nest. Any additional run in that session has to be started by the agent on the primary thread.